The security chief of an electric utility asks her staff which route, if any, leads an organization like theirs to Anthropic's most capable cyber model.

One route is Project Glasswing, which Anthropic launched in April to put Claude Mythos Preview, and its successor Claude Mythos 5, in the hands of a small group of organizations securing the world's most critical software. On August 21, 2026, Anthropic said it was continuing to expand access to Claude Mythos through Project Glasswing in collaboration with its partners in the U.S. Government.

Anthropic described a specific focus for that expansion: protectors of critically important infrastructure that meet strict security control requirements. Her staff report that protecting important infrastructure is one part of the description, and that meeting those strict security control requirements is the other.